**Q: How is the Claude Agent SDK email agent demo supposed to find my custom state types and components? And would edits need a restart?**

The plan is file-based discovery, according to the implementation checklist in the demo's undated UI state proposal. UI state templates, which define a type of persistent data, would be discovered in `ui-states/`, and hot reload is planned for them. A `UIStateManager` class would provide get and set operations, and GET and PUT HTTP endpoints would expose the state.

Components would be handled by a `ComponentManager` class, with discovery in `components/`. The checklist lists hot reload only for UI state templates and has no matching item for components. None of these items is checked off, so they describe intended work.